**Customer-linked workspace: no reassignment**

A customer-linked workspace under Enterprise Frontier Safeguards (EFS) on Claude Platform is a workspace tied to one customer through that customer's user profile. After creation, the customer can be neither changed nor removed. For that reason the workspace and its user profile are never to be reused for a different customer. If they are, the second customer's safety data goes to the bucket and key that belong to the first customer.